**Tool Reference: The CiteLLM Connector for Claude**

CiteLLM, which calls itself "the verification layer for answers from your documents," is available as a connector in the Claude marketplace on claude.com and can be added to Claude from its listing there. The connector provides 15 tools, and every name begins with the prefix `citellm_`. The listing gives the names only, so the three groups below follow what the names indicate.

*Handling and reading PDFs (seven tools)*

- `citellm_open_pdf_upload`
- `citellm_prepare_pdf_upload`
- `citellm_read_pdf`
- `citellm_read_pdf_pages`
- `citellm_search_pdf`
- `citellm_refresh_pdf_access`
- `citellm_delete_pdf`

*Evidence and export (five tools)*

- `citellm_review_evidence`
- `citellm_validate_evidence`
- `citellm_export_pdf`
- `citellm_export_report`
- `citellm_export_xlsx`

*Templates and usage (three tools)*

- `citellm_list_templates`
- `citellm_save_template`
- `citellm_usage`

The groups of seven, five and three add up to the full set of 15.

The evidence and export group sits alongside the review workflow that CiteLLM describes in its listing. A user can review up to 20 PDFs and 100 answers at once, and can approve or flag each answer individually. For an audit trail, meaning a record that can be checked later, the user can export either a highlighted PDF or an evidence report. The listing's description names those two export formats, while the tool list contains three export tools: `citellm_export_pdf`, `citellm_export_report` and `citellm_export_xlsx`.